**My app sometimes logs two user messages in a row, like when someone hits send twice with a follow-up thought. Do I have to merge them myself before calling Claude?**

The API combines them for you. Claude models are trained to operate on alternating `user` and `assistant` conversational turns, and the beta Claude Messages API (`POST /v1/messages`) combines consecutive turns of the same role in your request into a single turn. For example:

```json
[
  {"role": "user", "content": "Hello there."},
  {"role": "user", "content": "Can you explain LLMs in plain English?"}
]
```

These two entries in `messages` are treated as one `user` turn. The same rule applies to back-to-back `assistant` messages, which become one `assistant` turn.